Ten tools prefixed `cs-` and eight prefixed `rdr-` make up a set of 18 offered by one plugin in the Claude marketplace, and no tool in the set uses any other prefix. `cs-get-event-risk` is one from the larger group, and `rdr-get-peers` is one from the smaller. The plugin whose listing shows these tools is Fitch Solutions.